`platform.claude.com/spending/spend-limits` is the Claude Console page where an Admin-role user on Claude Platform on AWS sets monthly spend limits below the usage tier's cap. A limit is expressed in US dollars at list prices and covers the organization or a single workspace. Once it is reached, requests fail with HTTP 400 until it is raised or removed, or until 00:00 UTC on the first day of the next month. Spend can take about 2 hours to reflect recent usage, so usage can pass the limit, or the tier cap, and that overshoot is billed.